Elena edits a trade newsletter, and her developer built a tool that has Claude research stories online. She wants a list of the pages that each lookup turned up so she can open them herself. For now she retypes the queries in her browser and guesses.

The response already carries that list. With the web search tool in the Messages API, each search adds a `web_search_tool_result` block to the response. The block holds the list of results that search returned, and each result has a `title` and a `url`.

Her developer can walk through the response's content, find every `web_search_tool_result` block, and print the `title` and `url` of each result under the draft. The draft itself comes from the text blocks, which can sit between the searches and need to be joined to form the whole answer.